Linking a documented business process to related projects and workflows, and creating tasks for process improvement action items, are two actions that depend on a connected project tracker. The tracker appears under the placeholder `~~project tracker`. Both actions are given to Claude as instructions by the `/process-doc` skill, which belongs to the Operations plugin in Anthropic's GitHub repository anthropics/knowledge-work-plugins.